**Four assumptions to drop before building an eval with the `claude-api` skill**

Developers who run `/claude-api build-eval` to evaluate a Claude-powered app sometimes arrive with expectations that the workflow does not match.

**"The deliverable is a strategy write-up."** The workflow produces something executable. Its target is a trusted eval that could support deploy decisions, and prose about evaluation is explicitly not the goal.

**"An eval framework will have to be adopted."** No framework is imposed. The runner, meaning the code that executes the app against each input, is most often a plain Python script. A CLI, a pytest suite or another form is equally acceptable when it suits the stack, since the eval is meant to follow the codebase's existing structure.

**"Every design question must be answered from a blank page."** The main decisions are the grader type, the origin of the inputs, the meaning of "good" and the guardrails that matter. They are presented through `AskUserQuestion`, a tool that shows concrete choices, with the recommended one placed first and labelled "(Recommended)". One call can carry as many as four related questions, and each question has between two and four options.

**"Fixed choices leave no room for an unusual answer."** `AskUserQuestion` adds a free-text "Other" option automatically, so a developer whose inputs come from an unlisted place can type that in. The assistant does not add an "Other" option of its own. The tool is not present everywhere: headless runs may lack it, and the interview then proceeds with one short question at a time.